**Test plan: expected 400 errors for sampling parameters on the Claude API**

*Scope.* This plan covers a team's wrapper around the Claude API and how it handles `temperature`, `top_p` and `top_k`. Run every case once per parameter.

*Background.* Anthropic now and then deprecates a request parameter that has stopped applying to current models. Enforcement can come from a new model, which may reject the parameter, or from a new API version, which may remove it for all models. The cases vary both the model and the version for that reason.

| Case | API version | Model | Parameter sent | Expected result |
| --- | --- | --- | --- | --- |
| 1 | `2026-10-21` | Any model | Included | 400 error |
| 2 | Earlier | Claude 4.7 or later | Non-default value | 400 error |
| 3 | Earlier | Claude Mythos Preview | Non-default value | 400 error |
| 4 | Either | Any active model | Omitted | No error from these parameters |

*Reading cases 2 and 3.* Before `2026-10-21`, the trigger is narrower than in case 1. It takes a non-default value combined with a Claude 4.7 or later model or Claude Mythos Preview. These two cases also show that holding the wrapper on an older API version cannot keep custom values working for those models, since the request is still rejected with a 400.

*Reading case 4.* This is the state the wrapper should reach. Anthropic's recommended replacement is to omit the three parameters and use prompting to guide model behavior, and no other request parameter takes their place.

*Pass criterion.* After the change, the wrapper never sends the three parameters, and style requirements live in prompt text.